# Security briefing: download entries as untrusted text

Download entries in Claude's browser use tool (`browser_toolset_20260801`) sit in the `state_changes` array of a `browser_state` block, and the API renders their values into text that Claude reads. Treat `url`, `path` and `error` as untrusted.

**The URL.** It originates with the remote server. After redirects it often ends in signed query-string credentials:

```text
https://example.com/pricing/price-list.csv?signature=abc123
```

Remove the query parameters you don't want in Claude's context and sanitize the rest, both before reporting it and before deriving a filesystem path from it.

**Escaping.** Sanitizing is your job, but escaping is not. The API puts double quotes around `url`, `path` and `error` and escapes any double quotes and backslashes within them, so send the values unescaped.

**The path.** A `download_completed` entry should include `path`, for example `/home/user/downloads/price-list.csv`, only if another tool in the same environment can read the file there. The bash tool and `file_upload` are examples. Otherwise omit it, and `download_id` serves as the sole identifier.

**What each type may hold.**

| `type` | Always | Optional |
| --- | --- | --- |
| `download_started` | `download_id`, `url` | none |
| `download_completed` | `download_id`, `url` | `path`, `size_bytes` |
| `download_failed` | `download_id`, `url` | `error` |

Fields outside a type's row are not allowed, `size_bytes` must be a non-negative integer, and an optional value you leave out is absent from the rendered line.

**Enforced limits.** `download_id` must be non-empty. It shares with `url`, `path` and `error` a ceiling of 4,096 characters apiece and a ban on control characters and Unicode line or paragraph separators. A browser error message containing a newline therefore needs cleaning first. These limits are a minimum and do not defend against prompt injection.